**An IAM policy I'm auditing contains `roles/claude.viewer`. What does that role family belong to, and where is the product administered?**

That role is one of three that grant access to Claude Models on Google Cloud (Anthropic managed), the offering where Anthropic operates the Claude API for use through your Google Cloud project. The full set is:

```
roles/claude.admin
roles/claude.user
roles/claude.viewer
```

Management happens in the Claude Console at `platform.claude.com`. You reach it by opening it from the Google Cloud console, where this offering shows up as the option labeled **Anthropic managed**. The sibling offering, Claude Models on Google Cloud (Google managed), relies on Agent Platform IAM roles and is managed in the Google Cloud console itself.